An administrator whose company signs in through Okta, Entra ID (previously called Azure AD), Google, OneLogin, JumpCloud or Duo has a dedicated SAML guide to follow when connecting that Identity Provider to Claude for single sign-on. This applies to Team plans, Enterprise plans and Console organizations. The guides live under workos.com/docs/integrations, at pages such as entra-id-saml, google-saml, onelogin-saml and jumpcloud-saml. WorkOS, which hosts these pages, is the provider Anthropic uses for SSO setup and domain verification.